**Q: Isn't Amazon Bedrock just a pass-through to foundation models? I assumed model access was the whole product.**

Model access is only part of what Amazon Bedrock offers. It does serve foundation models from AI companies such as Anthropic through one API, but it also includes a broad set of the capabilities you need to build generative AI applications with security, privacy, and responsible AI. For example, you can privately customize Anthropic's Claude models with your own data, and you can build agents that execute tasks using your enterprise systems and data sources.